An event planning app has run the weather lookup that Claude asked for and now holds the string "72°F and sunny". The developer's first attempt pasted it into an ordinary chat message, with nothing tying it to the call that produced it. The Claude Messages API has a dedicated block for a tool's output, called `tool_result`. It sits inside the content array of a message whose role is `user`.

Suppose Claude requested the call with this `tool_use` block:

```json
{"type": "tool_use", "id": "toolu_abc123", "name": "get_weather", "input": {"location": "Paris"}}
```

The app answers with this message in its next HTTP request:

```json
{"role": "user", "content": [
  {"type": "tool_result", "tool_use_id": "toolu_abc123", "content": "72°F and sunny"}
]}
```

The value of `tool_use_id` is copied from the `id` of the `tool_use` block, which links the output to the call. The output itself goes in `content`.